Serverless functions run a co-working operator's occupancy bot, and each invocation rebuilds its request from saved messages alone. Ordinary chats work. Whenever Claude's script has stopped to ask for desk bookings, the follow-up fails.

The bot uses programmatic tool calling, which runs Claude's tool-calling code in a code execution container (tool version `code_execution_20260120` or later). A paused response includes a `container` object with an `id`. The Claude API rejects a continuation that has pending programmatic tool calls but no container ID, so the function must save that ID next to the messages. The Python SDK takes it as `container`:

```python
response = client.messages.create(
    model="claude-opus-5-6",
    max_tokens=4096,
    container="container_xyz789",  # Reuse the container
    messages=messages,
    tools=tools,
)
```

Here `messages` is the full history ending in the tool result, and `tools` is the original request's array.